`"invalid_request_error"` is the error type that marks a validation failure on an errored request in Claude's Message Batches API. Such a request needs fixing before it is retried. The type is read from the nested path `result.result.error.error.type`, with `error` written twice, and any other value there is handled as a server error that is safe to retry. In the TypeScript SDK, for a `result` from `client.messages.batches.results()`:

```typescript
if (result.result.type === "errored") {
  const apiError = result.result.error.error;
  if (apiError.type === "invalid_request_error") {
    console.log(`[${result.custom_id}] Validation error - fix and retry`);
  } else {
    console.log(`[${result.custom_id}] Server error - safe to retry`);
  }
}
```